A veterinary clinic manager named Tobias knows what he wants an automated receptionist to say, but he has no programming background. Many of his clients speak Spanish, and the receptionist has to know the clinic's hours and services.

With the ThunderPhone connector, Claude can create an AI phone agent from a plain-language description, so Tobias can write out the job in ordinary sentences. ThunderPhone is a voice AI platform whose agents answer and place real calls. The connector also lets him pick a voice and the languages the agent uses. For the clinic details, he can attach a knowledge base, a collection of documents for the agent. The final step is deploying the agent. The connector's tools for this work include `create_agent`, `create_knowledge_base`, `add_knowledge_document` and `deploy_agent`.